The log from a satellite imagery company's overnight job held a single clue:

```text
another Bundle Domain of the bundle has the same match and action
```

The developer on duty planned to download every host rule and compare them by eye until the twin turned up.

The response already names the twin. This message belongs to the Claude Tag API error code `domain_already_exists`, which has status `409`. A "Bundle Domain" is a domain entry, a rule in a Bundle that allows or blocks hosts, and the Bundle already has one with the same `match` and `action`. The ID of that conflicting entry is in `error.details.domain_id`.

She updates the job to log that field along with the message. These calls use a beta API for Claude Enterprise organizations only, with the header `anthropic-beta: experimental-claude-tag-2026-10-21`.